**Q: How many articles does the Claude and MongoDB RAG demo pull per question? I saw 150 somewhere and figured all of those get sent to Claude.**

Only five come back. In the Claude Cookbook tutorial "How to build a RAG system using Claude and MongoDB" (March 2024), the search stage of the MongoDB aggregation pipeline is written in Python as:

```python
{
    "$vectorSearch": {
        "index": "vector_index",
        "queryVector": query_embedding,
        "path": "embedding",
        "numCandidates": 150,
        "limit": 5,
    }
}
```

The 150 you saw is `numCandidates`, the number of candidate documents that the search considers. The number of results returned is set by `limit`, so the stage yields the top 5 matches. The variable `query_embedding` holds the VoyageAI embedding of the user's question.